A school district's scheduling tool lets Claude move classes around in a desktop timetable program. The developer already has Python functions that click and type, plus a hand-written loop that relays Claude's actions and pauses for a registrar's sign-off.

Python SDK 1.12.0 and TypeScript SDK 0.132.0, released with this feature on October 7, 2026, added beta classes for the computer use tool and the browser use tool. The developer subclasses the matching class and writes one method per tool against the existing automation. The desktop or browser control remains the developer's code, and the SDK does not supply it.

The SDK takes over the tool loop and runs the developer's approval callback, which is where the registrar's sign-off goes. For the browser, it also runs the URL and file policies that the developer sets.